**Is there something in the Claude marketplace for making math diagrams for my classes? I teach fourth grade and I'm new to all this.**

Yes, Coteach is a plugin listed in the Claude marketplace for that purpose. It helps K-12 math educators, meaning teachers from kindergarten through twelfth grade, create classroom-ready math diagrams directly in Claude. A fourth-grade teacher falls within that audience. The listing's tagline reads "Create classroom-ready K-12 math diagrams in Claude", and the page has an "Add to Claude" link. To use Coteach, you describe the visual you need in plain language, and it generates the diagrams for you.